**A deprecation is only a warning, right? I expect Claude Opus 4.8 to ignore the fast setting later and answer at normal speed.**

That isn't what Anthropic announced. The Claude Platform release notes of October 30, 2026 deprecated fast mode for Claude Opus 4.8 and scheduled its removal for November 30, 2026. They stated that after removal, a request with this combination would return an error:

- model: `claude-opus-4-8`
- setting: `speed: "fast"`

The stated outcome was a failed call, so code that sends both values needed a change before that date. For anyone who wanted to keep fast mode, the same notice named Claude Opus 5.5 as the model to migrate to.